The `custom_tool_use_id` field ties a tool result to the call that asked for it in Claude Managed Agents (beta). Its value is the `id` of the `agent.custom_tool_use` event, the event that announces the agent's call to a custom tool. The field sits in a `user.custom_tool_result` event next to `content` and `is_error`, sent like this in the Python SDK:

```python
client.beta.sessions.events.send(
    session_id,
    events=[
        {
            "type": "user.custom_tool_result",
            "custom_tool_use_id": call_id,
            "content": [{"type": "text", "text": text}],
            "is_error": is_error,
        },
    ],
)
```

`call_id` holds that event ID, and `text` holds the tool's output.